**I disable thinking in my Messages API calls. Where's the same switch for an agent in Claude Managed Agents?**

There isn't one. Turning off thinking, which makes Claude answer with no reasoning first, is available only on the Messages API, where you set `thinking.type` to the value that the model accepts. In Managed Agents thinking is always on. To make an agent respond faster or more cheaply, lower the effort on the agent's model. That is also the recommended first step on the Messages API, because at lower effort Claude can still think when a rare hard request arrives. If you move a workload from the Messages API to Managed Agents, plan to replace your thinking-off setting with an effort setting on the agent's model.